The `effort` setting has no universal default on the Claude API: both the default level and the supported range differ from model to model. After dropping a tier to cut cost, a developer resets effort to the new tier's own default, never to a hardcoded level, and sweeps down from there. Some tiers may not support `effort` at all. Such a tier is evaluated at its single default only.